**Seeing how the returns fold scored against the baseline**

The measured results of the 2026-10-08 Tamberwick Home run were removed from its write-up, so they have to be printed from the recorded logs. Change into `examples/support-desk` and compare the starting system (`baseline`) with the returns fold (`v1`):

```bash
python3 ../../skill/scripts/compare.py example-run/results baseline v1
```

This uses `compare.py`, a script shipped under `skill/scripts/` in the single-agent-loop-kit repository `anthropics/single-agent-loop-kit`.